**Per-surface skill metrics objects**

`BetaAnalyticsSkillChatMetrics`, `BetaAnalyticsSkillClaudeCodeMetrics`, `BetaAnalyticsSkillCoworkMetrics` and `BetaAnalyticsSkillOfficeMetrics` are four objects in the Claude API's beta Analytics API. Each holds activity metrics for a single skill on a given day, and they differ by surface. In the order named, they cover Claude.ai, Claude Code, Cowork and Office Agent. The Office Agent object breaks its metrics out by Office product.